"Will this identifier work?" asks a developer at an events agency. A colleague's claude.ai project, one long conversation in which Claude coordinates a conference's related work, needs a cost label. Every example the developer has seen uses an ID beginning with `claude_proj_`, and the colleague's link shows something else.

This project belongs to the new projects experience, whose IDs start with `chan_`. Anyone able to open the project can copy the ID from the claude.ai URL: it's the part following `/project/` and preceding any question mark. The project tag endpoints (Admin API, beta, Claude Enterprise) accept it in the position where a `claude_proj_` ID would go. In the Python SDK, with the copied ID in `project_id`:

```python
import anthropic

client = anthropic.Anthropic()

project_tags = client.beta.organization.apps.projects.tags.update(
    project_id,
    tags={"cost_code": "CC-4410"},
)
```

The client needs an Enterprise Admin API key with `write:project_tags`.